# Questions and Answers on Assembled Assist

**What is Assembled Assist?**
It is the omnichannel AI agent and copilot offered by Assembled, a support operations platform, and it relies on Claude. The platform's role is to coordinate humans in partnership with AI agents instead of replacing human agents.

**Which companies use Assembled?**
Anthropic's case study of Assembled lists Brooks, Warner Brothers, Robinhood and Stripe as industry leaders that use the platform to deliver support at scale.

**Why did Assembled pick Claude?**
The case study cites three qualities: superior reasoning, reliability and a natural conversational tone. After Assembled moved its workflows to Claude during a competitor's outage, co-founder John Wang said, "Claude performed so well that we're reevaluating our entire model infrastructure." He described the reasoning capabilities as significantly better and the tone as much more natural "even out of the box." His remarks did not specify which Claude version he meant.

**How does Assist handle outages?**
Assist is built on a multi-model architecture that enables seamless failover, which means moving work to an alternative during an outage. A secure failover architecture for enterprise reliability is also among its listed capabilities.

**How soon have customers seen results?**
One example comes from a leading consumer software company that the case study does not name. Within its first two weeks on Assist, it saw material improvement in both average handle time per case and CSAT, a measure of customer satisfaction. The company planned to automate at least 25% of all support tickets as part of a company-wide growth push.